The `index` field appears in all three content block events of a Claude API stream in Server-Sent Events (SSE) form: `content_block_start`, `content_block_delta` and `content_block_stop`. It identifies the content block that the event concerns. A simple reply has a single text block, so the value is `0` throughout. In `content_block_stop`, `index` is the only field besides `type`:

```
event: content_block_stop
data: {"type":"content_block_stop","index":0}
```